**Q: My Managed Agents session mounts a repo and also uses GitHub's MCP server. That's two GitHub secrets. Which goes where in Go?**

Each has its own place on the session. The token for the mounted repository is set as `AuthorizationToken` directly on the repository resource. The GitHub MCP credential is kept in a vault, the Claude Managed Agents store for MCP server credentials, and the session attaches that vault through `VaultIDs`. Inside `anthropic.BetaSessionNewParams` it looks like this:

```go
VaultIDs: []string{vault.ID}, // vault holding the GitHub MCP credential
Resources: []anthropic.BetaSessionNewParamsResourceUnion{
    {
        OfGitHubRepository: &anthropic.BetaManagedAgentsGitHubRepositoryResourceParams{
            URL:                "https://github.com/org/repo",
            MountPath:          anthropic.String("/workspace/repo"),
            AuthorizationToken: "ghp_your_github_token", // repository token
        },
    },
},
```

Both fields are set in the same `client.Beta.Sessions.New` call.